**Gaps in plant data: the idea behind "Absent is not zero, and stale is not current"**

Claude for Manufacturing is a plugin in Anthropic's `anthropics/claude-plugins-official` repository on GitHub. It is a reference implementation and is not actively maintained. Its skills handle plant work such as quoting jobs, diagnosing breakdowns and reporting the morning numbers, and they share a guidance file, `shared/absent-is-not-zero.md`, titled "Absent is not zero, and stale is not current." The file targets what it calls "the single most common way a manufacturing skill produces a confident wrong answer."

The error it describes always has the same shape. A file fails to land, a row fails to match, a field comes back empty, or an export stopped running three weeks ago. The skill then treats the hole as information about the plant, when it is only information about the data. The output is clean and confident, and it errs in the direction that conceals the problem, so nothing appears to need checking.

The guidance gives two reasons why manufacturing suffers from this more than most domains. First, a plant runs five to eight systems that different departments bought at different times, and each one identifies the same physical thing differently. With no single database, joins fail constantly, and a failed join resembles an absence. Second, most data arrives as files on a schedule. When a scheduled export stops, nothing errors. The folder stops getting newer while downstream numbers are still reported as today's.

One rule answers both problems. Before a skill reports any figure, it asks what would produce that figure if the plant were fine and what would produce it if the data were broken. When the two explanations cannot be told apart, the skill says so and does not choose between them.